The shared-prefix, varying-suffix pattern is a prompt caching layout for the Claude API. It divides one user message into two text blocks and puts the `cache_control` breakpoint marker on the first block only. That first block holds the context that many requests have in common. The second holds the question, and it stays unmarked because it differs every time.

```json
"messages": [{"role": "user", "content": [
  {"type": "text", "text": "<shared context>", "cache_control": {"type": "ephemeral"}},
  {"type": "text", "text": "<varying question>"}
]}]
```